**`UserMessageParam` replaces `Role = Role.User` in the Claude API C# SDK v13**

`UserMessageParam` is one of three per-role classes that make up the `MessageParam` union in version 13 of the C# `Anthropic` package (API version `2026-10-21`). The class stands for the role, so no `Role` is assigned, and an instance converts to the union implicitly. Content goes in an initializer or the constructor:

```csharp
Messages = [new UserMessageParam { Content = "Hello, Claude" }],
```

`new UserMessageParam("Hello, Claude")` works as well. `BetaMessageParam` is likewise a union of its own three role classes. In v12, both were classes with settable `Role` and `Content`.